Kwame reports token usage per project for his engineering department. To learn how much went into Claude's reasoning, he has been adding up the live numbers that drive his app's progress counter and storing the sum as the official figure.

Those numbers come from `thinking_tokens` messages (`SDKThinkingTokensMessage`, Claude Code v2.1.153 or later) in the TypeScript Agent SDK, and their `estimated_tokens` and `estimated_tokens_delta` fields are estimates meant for progress display. The final count for the top-level agent loop is on the result message, at `usage.output_tokens_details.thinking_tokens`, and that is the value Kwame should record.

Two limits apply. The count is there when the model or provider reports a breakdown, so his reporting code has to handle runs without it. It also leaves out subagent tokens, so for a project that delegates work to subagents, the figure describes the top-level loop alone and his report should label it that way.